Closing out a month involves working through a close checklist, preparing journal entries, and producing close reports. Anthropic provides an agent template for Claude that performs those three tasks, named Month-end closer. It falls in the finance and operations half of Anthropic's ten pre-built agent reference architectures for financial services, and analysts review and approve its outputs before anything moves downstream.